Every time Priya moves her Claude Code session to an Opus model, she pastes the same note telling Claude to hand implementation work to subagents. She often forgets.

A `PostModelSwitch` hook, available in Claude Code v2.1.251 or later, sends the note for her. It runs after the session's model changes and has two ways to give Claude context: print plain text to stdout and exit 0, or return an `additionalContext` string in JSON output. Either way, Claude Code delivers the text to Claude with the next request after the switch. This settings entry uses the plain-text route, and its matcher selects any Opus model:

```json
{
  "hooks": {
    "PostModelSwitch": [
      {
        "matcher": ".*opus.*",
        "hooks": [
          {
            "type": "command",
            "command": "echo 'On Opus, delegate implementation work to subagents and keep this conversation for planning and review.'"
          }
        ]
      }
    ]
  }
}
```